A partner at a private-markets firm leads three live transactions and is trying to picture where an AI model fits in her week. She can see how it might help a junior analyst, but she makes pricing calls and wants to know what Claude would do for someone in her seat.

Anthropic's guide "The AI Investment Firm," in its front-office chapter on portfolio management and deals, casts Claude as a chief of staff for the book or the portfolio. The role applies both to portfolio managers and to deal partners like her, who lead transactions at private-markets firms. Three jobs define it: Claude ranks the morning's news by exposure, answers questions about positions and portfolio companies, and runs scenarios in the analyst's model. The guide's reasoning is that sizing and pricing decisions then rest on the team's own numbers.